**Q: Doesn't `claude remote-control` just quit if you run it in a folder you haven't trusted?**

That was the earlier behavior, and Claude Code 2.1.284 changed it. From that release, running the command in a folder you haven't trusted yet makes it ask for workspace trust on the terminal instead of exiting:

```bash
claude remote-control
```

Workspace trust is still part of the process, since the command asks you for it. The difference is that the question appears on the terminal where you ran the command, so you can answer it there. The Claude Code changelog lists this as an improvement to `claude remote-control` in version 2.1.284.